Students in a debate-practice app watch the opposing argument appear word by word. After turning on the SDK's automatic resending of declined requests, the TypeScript developer removed the "please try another motion" screen. A tester then hit a declined request that was never retried, although a backup model was still unused.

This is permitted behavior of the Anthropic SDK's refusal-fallback middleware. When registered, it resends requests made through `client.beta.messages` to a fallback model after Claude declines them with `stop_reason: "refusal"`. Streaming is the exception: on a streaming request, the middleware can return the refusal to the calling code without sending the request again. Having a fallback model left does not rule this out.

Since the app streams, registration gives no guarantee of a second try. The developer should restore the screen and show it whenever a streamed response has `stop_reason: "refusal"`.